An apprentice using a locksmith-training app asks something that `claude-opus-5` declines. The Python developer planned to delete that exchange from history by hand so the lesson can go on.

The SDK thread helper for message threads (beta, header `message-threads-2026-08-12`) makes the deletion unnecessary. A thread is a conversation held on the server, and a continue request can't remove a refused turn from it. So the helper returns the `stop_reason: "refusal"` response as usual, takes back the messages passed to that call, and opens a new thread on the next turn from the conversation as it stood before the refusal. The app's part is to send a rephrased message.

Streaming works the same way: if the app stops reading after the stream shows `stop_reason: "refusal"`, the helper counts the turn as refused. Messages staged with `thread.append(...)` or given at helper creation aren't taken back.